**Q: I lead a legal team and I'm curious what a department-wide Claude Cowork setup actually handles. Is there a real example from Anthropic?**

There is. Anthropic's Legal plugin is the example given for Level 4, the top rung of Anthropic's five-level Claude Cowork maturity model, where each department runs a plugin: a curated, admin-provisioned bundle. The Legal plugin covers three kinds of work, namely intake triage, regulatory monitoring and exec updates. Anthropic's guide "Deploying Claude across your organization" describes these as "encoded once and shared with the whole team." Legal is one of four departments the model names at Level 4, alongside Sales, Finance and Marketing.